**Four questions for planning a Claude rollout**

Anthropic's on-demand webinar "Enterprise Readiness: A CISO's Guide to Deploying Claude" covers topics that a security team can treat as a set of planning questions.

**1. Where will the organization get Claude?**
Two deployment models are compared in the webinar. In the first, Claude is used directly from Anthropic; in the second, it is used through the organization's cloud provider. The webinar examines the trade-offs and the effect of each model in three areas, which are data handling, identity, and the question of which controls belong to the organization.

**2. Which controls apply?**
A control family is a group of related controls. For Claude Enterprise, the webinar names admin policy, audit logging, data governance, and identity and access as the families that matter. It also addresses what's new in them and how security tools that the organization already operates can plug in.

**3. Who goes first?**
Anthropic's view, stated in the webinar's description, is that the strongest rollouts begin with the organization's own innovators. The strongest programs, it says, run a scoped beta, meaning a trial of limited scope, with internal early adopters.

**4. What happens when use goes beyond chat?**
Two of the webinar's topics concern this step. One is how to secure agentic work on a user's machine. The other is how an organization can move from chat to Claude Code without losing visibility.